A conversation thread on the Claude API can lose its prompt cache because the requested JSON format was altered between requests. Developers who rely on prompt caching together with structured outputs avoid this cause of invalidation by keeping the response schema the same throughout the thread. The field to hold steady is `output_config.format`, since a change to it invalidates the cache for that conversation.